Sometimes a developer can picture every step of a task in advance and knows the exact order in which those steps must happen. In that situation, an application on the Claude API can be written as a fixed chain of calls to Claude, defined beforehand and aimed at one known problem or a known set of problems. This architecture is called a workflow.